**Q: I'd like my admin page to list loaded plugins along with their version numbers. Does the Claude Agent SDK for TypeScript expose that, or must I open each manifest myself?**

The SDK reports it for you. Version 0.3.214 of the TypeScript SDK began including each plugin's manifest `version` in two places: the `plugins` entries of the `system/init` message, and the `reload_plugins` response. Your page can fill its list from `system/init` and refresh the version numbers from the `reload_plugins` response after a reload. The value is the `version` from the plugin's manifest, and reading it this way requires 0.3.214 or later.